Halfway through rotating the root certificate for a vending machine operator's restocking assistant, the installer quits because too many certificates are registered. The developer's instinct is to go back to step one. For a Claude Enterprise MCP tunnel whose certificate authority (CA) was created by setup, don't start the procedure again when setup stopped at the limit of two certificates.

The first step of the replacement is to print the CA fingerprint and record it, and an interrupted replacement continues from that record. So the developer makes room for one more CA, then picks up at the **Run setup** step with the old fingerprint already written down. Had the work been interrupted without setup stopping at the limit, the developer would continue with the same recorded fingerprint and make no room.